The owner of a small cooking school complains that the Zoom classes embedded on her website look soft, do not show students in a grid, and offer no way to swap the background. She asks her developer whether these are separate bugs.

They can share one cause. The zoom-meeting-sdk-web skill, in the partner-built Zoom plugin of Anthropic's knowledge-work-plugins repository, calls SharedArrayBuffer critical for HD in the Zoom Meeting SDK for Web. SharedArrayBuffer is a browser capability, and the skill lists four advanced features that it enables: 720p/1080p video, gallery view, virtual backgrounds and background noise suppression. The developer's first step is to serve the meeting page with the two HTTP headers that turn it on:

```
Cross-Origin-Opener-Policy: same-origin
Cross-Origin-Embedder-Policy: require-corp
```